When a contact happened, which way it went, by what medium, who took part and how long it ran are the first details recorded for each client communication in the Claude for Law School Clinics plugin. The time, direction and medium go in a heading of this form:

```markdown
## [YYYY-MM-DD HH:MM] — [in / out] — [medium]
```

Below it come the fields `Who (student)`, `Who (client side)` and `Duration / length`, and the client-side field may name a third party such as opposing counsel instead of the client. This is the start of the log entry template for the `client-comms/` folder in Anthropic's `legal-clinic` plugin.